**The Rally MCP plugin's tools compared by area of work**

The Rally MCP plugin (rally-mcp) in the Claude marketplace lists its tools by name. A tool here is a named operation that the plugin makes available to the AI assistant. Read by their names, the listed tools fall into four areas.

| Area | Tools listed include |
|---|---|
| Building and managing studies | `build_study`, `build_screener`, `build_survey`, `close_study`, `get_consent_forms` |
| Recruiting and participants | `build_recruiting`, `check_recruiting_feasibility`, `build_external_panel_audience`, `decide_external_panel_applicants`, `create_population`, `add_people_to_study`, `append_note_to_participant`, `cancel_incentive` |
| Interviews | `get_interview`, `get_interview_brief`, `add_interview_guest`, `change_interview_host`, `cancel_interview` |
| Messaging | `draft_message`, `edit_study_message_template`, `cancel_message_campaign`, `get_participant_email_activity` |

Two more entries, `get_my_availability` and `get_current_user`, are also on the plugin's list.

Of the four areas, recruiting and participants has the most names shown, with eight. The study and interview groups have five each, and messaging has four.

The leading verbs cut across these areas. Five names begin with "build": three belong to study work (`build_study`, `build_screener` and `build_survey`) and two to recruiting (`build_recruiting` and `build_external_panel_audience`). The three "cancel" tools are spread over three different areas, with `cancel_incentive` in recruiting, `cancel_interview` among the interview tools and `cancel_message_campaign` in messaging. Names starting with "get" turn up in study work, interviews and messaging, while none of the eight recruiting and participant names uses that verb.